The weekly limit reset on the Claude Team plan happens at a fixed time each week that is assigned to the account, for both Standard and Premium seats. The reset day and time stay the same regardless of when the member starts using Claude or when the subscription began. Every cycle delivers the full weekly allowance. The next reset time appears in Settings > Usage.